**Q: What happens when a new document gets into Eve Legal? Is it a RAG pipeline?**

It used to be. About a year before Anthropic's case study on the company, Eve Legal moved its whole system from a retrieval-augmented generation (RAG) architecture to an agentic one. In the platform as the case study describes it, Claude handles several steps when a new document lands. It classifies the document, triggers the right workflow, extracts the contents, and builds them into the case's chronology and downstream drafts. Lawyers at the plaintiff firms that use Eve work with all of this conversationally, chatting with their cases directly inside Eve.